# Code review: a cache breakpoint on a deferred tool (Claude Messages API, tool search)

A pull request adds the tool search tool, which lets Claude find and load tool definitions on demand, to a Messages API request. One definition is written as follows, and the author has also added `cache_control` to it to mark a prompt cache breakpoint:

```json
{
  "name": "list_issues",
  "description": "List items",
  "input_schema": { "type": "object" },
  "defer_loading": true
}
```

**Blocking: `cache_control` on a deferred tool.** The `defer_loading: true` setting holds a definition back until a search discovers it. A tool with that setting can't carry `cache_control` as well, and the API answers the combination with a 400 error. Move the breakpoint to a tool that isn't deferred.

**Keep the busiest tools loaded.** This change defers everything except the search tool itself. The recommendation is to leave the 3–5 most frequently used tools non-deferred. Any of them could then hold the cache breakpoint.

**Rename the tool.** Prefix names consistently by service or resource, as in `github_` or `slack_`, so that one search matches the entire group. Here `github_list_issues` would be found together with the other GitHub tools.

**Rewrite the description.** "List items" gives a search little to match. Make it clear and descriptive, with the keywords that users say when they describe the task. After release, monitor which tools Claude discovers and revise the descriptions accordingly.

**Add to the system prompt.** Include a section that names the available tool categories, for example: "You can search for tools to interact with Slack, GitHub, and Jira."